**A wrong mail username or password in self-hosted Managed Agents**

When risk detection email from a self-hosted Claude Managed Agents server fails because of incorrect mail credentials, there are two values to review: the `mail.username` setting and the password held in the `CMA_MAIL__PASSWORD` environment variable. Correct whichever is wrong, and restart. The sign that these values need attention is a 535 reply from the mail server, logged with the text `the server answered 535`.